Claude Managed Agents can be run by AWS customers in two ways, and the difference is who operates the service and processes the data. AWS operates Claude Managed Agents for Amazon Bedrock. Anthropic operates Claude Managed Agents on Claude Platform on AWS. Anthropic calls the Bedrock option, announced in public preview, the right fit for enterprises that need AWS as their data processor or want inference kept in a supported geography.